**The deploy command for our Enterprise Frontier Safeguards bucket has a weird string at the end of the stack name. Is that a placeholder I'm supposed to replace?**

It's a real value, so leave it in place. The CloudFormation stack for customer-owned storage on Amazon S3 in Enterprise Frontier Safeguards (beta) is named in this pattern:

```
anthropic-storage-<RoleDigest>
```

`RoleDigest` is 20 characters long, and the Claude Console's **Connect storage** dialog has already put it into the deploy command for you. The template accepts only that stack name and refuses any other, so editing the suffix, or swapping in a friendlier name, makes the template refuse it. Run the command as the dialog shows it.